**We're moving our company's chat history into Zoom from another vendor. Which permissions does the import app need, and how would it look up the Zoom IDs?**

Zoom's classic OAuth scopes include two for chat migration. `chat_migration:write:admin` is described as "Migrate chat history from another vendor", and the Zoom plugin's `classic-scopes.md` reference lists five APIs for it: Migrate a chat channel, Migrate channel members, Migrate chat messages, Migrate chat message reactions, and Migrate 1:1 conversation or channel operations.

ID lookups belong to `chat_migration:read:admin`, which views information about a chat history migration. Its two APIs are Get migrated Zoom user IDs and Get migrated Zoom channel IDs. Neither lookup API is listed under the write scope.